**Q: I assumed that once an email is blocked by its sensitivity label, the whole thread is off limits to Claude. Is that right?**

That assumption is mistaken. With a `sensitivityLabels` list on Claude Desktop's local Microsoft 365 connector, an Outlook email is blocked when it carries one of the Microsoft Purview labels on your list. The block doesn't extend to a reply or forward that quotes the blocked email. Such a message is blocked only if it carries a listed label itself.

Suppose a colleague forwards a labeled email and the forward has no listed label. Claude can't read the original through the connector, but the list doesn't stop it from reading the forward, including the quoted text. Email label checks start with Claude Desktop 5.1231.0.